**Q: I assumed `AnthropicBeta` in the Claude API was a closed enum, so only the listed names would fit the type. Is that right?**

No. In the Claude API's Beta reference, `AnthropicBeta` is defined as a string or one of the listed values, so a plain string fits the type as well. It is the type for the beta names that you send in the `anthropic-beta` header. The listed values include `computer-use-2024-10-22`, `computer-use-2025-01-24` and `output-128k-2025-02-19`, plus 54 more:

```
AnthropicBeta = string or "computer-use-2024-10-22" or "computer-use-2025-01-24" or "output-128k-2025-02-19" or 54 more
```

For how to send these names, and where to find the name that a given feature needs, the reference points to the Beta headers documentation.